**Deliverables and success of the MCP Authorization Interest Group**

The Model Context Protocol (MCP) Authorization Interest Group produces drafts and demos. Its outputs are authorization SEPs (proposals in MCP's SEP process) and ext-auth extension specifications with the group's feedback recorded, reference implementations and conformance scenarios, interoperability and deployment reports, and published meeting notes. The group counts itself successful when authorization proposals arrive at Core Maintainer review with cross-topic feedback already incorporated, and when shipped extensions gather independent implementations that interoperate.